**Re-signed links and re-uploaded files in a running conversation**

Re-signing a link is safe on the Claude API as long as the new link delivers identical bytes, because preserved thinking judges URL-sourced images and documents by content. A re-upload that yields different bytes breaks the history that earlier `thinking` blocks are verified against. Repairing it midway by moving the block from `url` to another source type also edits history, so media used over several turns should start as base64 or a `file_id`. A changed block or changed bytes report pattern `image_url_resigned` and kind `media_content_changed`.